**Self-test: the Anthropic C# SDK in five questions**

Cover the answers and try each question first.

**1. A project file references the NuGet package `Anthropic` at a 3.X version. Is the project on Anthropic's official C# SDK?**
No. The official SDK begins at version 10 of that package. Releases 3.X and below are the tryAGI community-built client. The command that adds the `Anthropic` package is `dotnet add package Anthropic`.

**2. That project's owners want to stay on the community client. What do they edit?**
They edit the package reference, replacing `Anthropic` with `tryAGI.Anthropic`, the package to which the tryAGI SDK moved.

**3. A developer creates an `AnthropicClient` and sets neither the `BaseUrl` property nor `ANTHROPIC_BASE_URL`. Where do requests go, and does the SDK supply a credential value in the same way?**
Requests go to the default, `"https://api.anthropic.com"`. The credential properties differ: neither `ApiKey` nor `AuthToken` has a default value.

**4. A script authenticates with a service account key that is scoped to the organization. What else must its Claude API requests carry?**
They must carry a workspace ID in the `anthropic-workspace-id` request header. The same applies to a personal key scoped to the organization. The C# SDK has a per-request option for selecting the workspace.

**5. An SDK method exists only in streaming form. What can be said about its name and return type?**
Its name ends in `Streaming`, since the suffix is applied whether or not a non-streaming twin exists. It returns `IAsyncEnumerable`, and like other streaming methods it generally corresponds to an SSE (server-sent events) or JSONL response.